**Bedrock Messages API lineup for browser use**

Amazon Bedrock's Messages API accepts the browser use tool (`browser_toolset_20260801`) with 10 models:

- Claude Fable 5.1 and 5
- Claude Mythos 5.1 and 5
- Claude Opus 5.5, 5 and 4.8
- Claude Sonnet 5.5 and 5
- Claude Haiku 5.5

Four models from the Claude API's list are not included: Claude Fable 5.2, Mythos 5.2, Opus 5.6 and Sonnet 5.6. Amazon Bedrock (bedrock-runtime) is a separate platform entry with its own list.